**The scope of an approval with Managed Agents async tools**

An approval in a Claude Managed Agents session with async tools holds exactly one call. Async tools let the agent call tools from scripts, and Managed Agents is in beta (header `managed-agents-2026-04-01`). During the wait, three things can continue: the agent itself, its other scripts, and the remaining calls of the same script. The server can delay a call, however. With a custom tool, the hold is your job: keep the call waiting in your client until you allow it.